**Q: Leadership wants to know how much of all our pipeline Common Room sourced. Surely Claude can just use our CRM lead-source field for that?**

Not as Common Room attribution. The Common Room plugin's roi-attribution skill lets Claude show a lead-source field only as the customer's own channel label.

Whole-pipeline questions go to path C, which places outcomes by month beside activity by month. Activity comes from `records` by `["month"]` with the `repMetrics` agreed to count as sourcing. The result is labelled "correlation, not attribution". Because these counts include failed and in-progress sends, Claude calls them attempts rather than successful actions. Claude is also to offer path A, the action-first domain match, on the top play.